**So our internal wiki's MCP server lives on one Linux box, and I'd love for teammates to use it from claude.ai. We have Claude Enterprise with tunnel access. What do I run on that machine?**

Set up the MCP tunnel stack with Docker Compose, which is the path for a Linux host; Helm is the one for Kubernetes. The stack consists of containers from Anthropic's published images, and it runs with tokens that an Owner creates in claude.ai under **Organization settings > Tunnels**. Give the stack a route, a name pointing to your Model Context Protocol (MCP) server's internal URL. After the Owner adds the connector, test a tool call from Claude rather than a browser or `curl`. Require authentication on the server too, since the tunnel doesn't authenticate callers.